A site reliability engineer named Kwame has a hook in his Claude Code plugin that keeps running past its time limit. He wants to know where to start.

The README for the hook-development utility scripts in the plugin-dev toolkit, found in the anthropics/claude-plugins-official repository, gives three suggestions for a hook that times out. It suggests reducing the timeout in `hooks.json`, the file that configures the plugin's hooks, optimizing the hook script's performance, and removing long-running operations from it.

The same toolkit helps Kwame find the slow part and measure his changes. `hook-linter.sh` includes long-running code detection, and `test-hook.sh` measures execution time and accepts a timeout in seconds through `-t`, with 60 as the default:

```bash
./test-hook.sh -v -t 30 my-hook.sh test-input.json
```